MCP Tasks, which are calls that an MCP server runs beyond the usual time limit for an MCP tool, can be canceled at the session budget cap in Claude Managed Agents (beta). The condition is that they are the only calls running on a thread. The server then cancels the MCP Tasks, ends their scripts and closes the open calls of those scripts. Calls that wait on you are closed as well.